Plugins that an engineer turns on for their claude.ai account are one way plugins reach Claude Code. A platform or IT admin who wants to keep that set out can stop Claude Code from downloading and loading it through managed settings, the policy individual engineers cannot switch off. The entry to add is `"syncClaudeAiPlugins": false`.